Voice mode in the Claude apps may sometimes fail to recognize your voice correctly. Three checks address the problem. First, find a reasonably quiet spot, or change to push-to-talk mode, in which you hold a button while you speak and release it afterward. Second, confirm that your device grants Claude permission to use the microphone. Third, talk clearly and keep a normal pace.